`ripgrep` is a Linux-only option of Anthropic Sandbox Runtime (srt) that sets how the ripgrep search program is invoked for the deny-path scan. Its default value is:

```json
{ "command": "rg" }
```

Two more fields are available. Anything listed in `args` is passed before srt's own arguments, and `argv0` overrides `argv[0]` for a multicall binary.